**Q: What's in the sample Q2 2024 forecast from the Chief of Staff agent cookbook?**

The Q2 2024 Financial Forecast in the Chief of Staff agent example of Anthropic's claude-cookbooks repository is a Markdown document about the fictional TechStart Inc. It opens with an executive summary, then gives current cash, runway (how long the cash lasts at the current spending rate) and revenue metrics. A monthly cash flow forecast table for April to June 2024 follows, along with key financial ratios. Later parts cover the impact of strategic initiatives, a Series B fundraising timeline, and risks with mitigation strategies. Recommendations are split into immediate actions and medium-term strategy, and an overall financial health score, 8.5/10 in the sample data, comes near the end.